"Verify Output" is Step 4, the last step for non-fillable PDF forms in FORMS.md, the guide belonging to the pdf skill in Anthropic's anthropics/skills repository. Once the form has been filled, Claude is instructed to convert the resulting PDF into images and verify that the text is placed correctly:

```
python scripts/convert_pdf_to_images.py <output.pdf> <verify_images/>
```

Here `<output.pdf>` is the filled document and `<verify_images/>` is the directory that receives the page images.